Now and then a session on Nadia's hosts never gets going: the Claude process is spawned, fails to initialize, and holds a slot while other people wait. She would like the slot back in under a quarter of an hour.

The Claude Code self-hosted runner, which executes cloud sessions on a company's own machines (public beta on Team and Enterprise plans), has `--startup-timeout-min <n>` for this. It sets how long the runner waits on a child process that hasn't initialized before releasing the session's slot. The default is 15 minutes, and `0` disables the timeout.

```bash
--startup-timeout-min 5
```

In the environment, that is `SELF_HOSTED_RUNNER_STARTUP_TIMEOUT_MS=300000`; a value of `15` there means 15 milliseconds. On v2.1.337 or later, a resumed session that loads with nothing to run can fall under the idle limit, `--release-idle-session-min`, if that limit comes first.